Priya built an inventory lookup server for a bike shop chain and added it to claude.ai as a custom connector. Her endpoint is up, yet clicking Connect shows "Couldn't reach the MCP server." She has spent an hour hunting for a network outage.

The message does not always mean a network failure. Her server speaks MCP (Model Context Protocol) and requires authentication, so Claude performs OAuth discovery before it can connect. In that step Claude reads metadata documents to locate the authorization server that handles sign-in. When discovery fails, Claude on claude.ai or in the desktop app can report "Couldn't reach" even though the MCP endpoint itself is reachable.

Priya should request the discovery documents from a public network, starting with the protected resource metadata, which should return `200` with valid JSON:

```bash
curl -i https://your-server.example.com/.well-known/oauth-protected-resource
```